The file voice-constant-tone-flexes.md is a reference document in the brand-voice-enforcement skill of Brand Voice, a Tribe AI plugin for Claude Cowork. It sits in the anthropics/knowledge-work-plugins GitHub repository, at partner-built/brand-voice/skills/brand-voice-enforcement/references/voice-constant-tone-flexes.md. The document sets out the skill's core mental model for brand voice enforcement, which its title states in short form: voice is constant, and tone flexes by context.